**Can I delete my own event loop now that I'm using the session tool runner for Claude Managed Agents?**

Keep it. The Python SDK's session tool runner (`client.beta.sessions.events.tool_runner`) executes allowed custom tool calls, but it doesn't send tool confirmations and doesn't show you the agent's messages. It is meant to run alongside a loop you write with the `AsyncAnthropic` client.

That loop streams events, sends the `user.message`, reads agent output and answers paused calls. It must also reconnect until the turn is over. In the side-by-side pattern, the runner's task is cancelled as soon as your loop returns. Because an event stream can fail or close without an error mid-turn, a loop that returns at that point would stop the runner early.